**Q: We're starting to build agents ourselves. Did Doppel share any lessons from its experience with Claude?**

Doppel's Head of Applied Cyber offered one in Anthropic's case study on the social engineering defense company: it is important to invest in measuring performance as much as in the agent itself. The executive named three parts to this. Teams should build evaluations early, make sure those evaluations reflect real customer value, and keep a feedback loop from the real world. In that executive's words, "This foundation provides the confidence to move faster as the models get better."